**The VM workspace bundle**

The VM workspace bundle is required on any device that can run Claude's virtual machine while Unified Claude (the single tab for chats and tasks) is on in Claude Desktop on third-party platforms (3P). A device that lacks the bundle downloads it from `downloads.claude.ai` when the user starts their first new conversation, and the download is more than 1 GB. If a proxy or firewall limits downloads on the network, admins need to make changes so the download can succeed.